**Is Anthropic's Admin API curl-only?**

*Last time I looked, I had to hand-roll HTTP requests to manage our organization. Still the case?*

No. The Admin API, which manages your Anthropic organization (members, invites, workspaces, API keys and so on), is in every Anthropic SDK in releases from August 26, 2026 on. You reach it under `client.beta.organization`. The `ant` command-line tool has it as well, under `ant beta:organization`. If your SDK release predates August 26, 2026, upgrade it.

Raw HTTP is still needed for the two legacy reports, `GET /v1/organizations/usage_report/messages` and `GET /v1/organizations/cost_report`, which the SDKs do not include.